**Q: Where in the Claude Console do I confirm which bucket gets our transcripts? This is Enterprise Frontier Safeguards on Claude Platform on AWS.**

Open the [Workspaces](https://platform.claude.com/settings/workspaces) page and select the workspace. Under **Data retention**, find **Cases, transcripts**. It should show the bucket you selected under **Safety Case and Transcript storage**, the setting that decides where Anthropic sends Transcripts and Safety Cases for your team to read.

If **Cases, transcripts** is missing, or it names a different bucket, hold off on real traffic and contact your Anthropic account team first. This check is part of verifying a workspace after you turn on Enterprise Frontier Safeguards (EFS), which is in beta.